The Start tier of the Claude API has a monthly spend cap of $500 USD, and the Build tier has a cap of $1,000 USD. Each figure is the maximum that an organization on that usage tier can spend on the API per calendar month. The organization can view its cap, and set a limit of its own, under Spend limits in the Claude Console at `platform.claude.com/spending/spend-limits`.